**Computing per-day token totals from Claude API usage data (Python)**

A daily total requires adding up every entry reported for that day rather than reading only the first one. The code therefore needs two loops: an outer one over the time buckets and an inner one over each bucket's entries. In a Messages Usage API response, the buckets are in `data`, the entries are in `results`, and the first ten characters of `starting_at` give the date.

```python
for bucket in response["data"]:
    bucket_uncached = 0
    for result in bucket["results"]:
        bucket_uncached += result.get("uncached_input_tokens", 0)
    print(bucket["starting_at"][:10], bucket_uncached)
```